# AI assistance in the Model Context Protocol project

The Model Context Protocol (MCP) project has an AI Contribution Policy that governs how people use AI tools when they contribute. Its starting position is favorable. The project welcomes and encourages AI tools, and many valuable contributions have been improved with AI help in code generation, bug fixes and feature evolution.

One condition comes with that welcome: any kind of AI assistance must be disclosed. Agents such as Claude Code and Codex are named as examples, but the rule is not limited to them. Trivial changes, like a spacing correction or a typo fix, are exempt and need no disclosure.

## Why disclosure is required

Two reasons support the rule, and both concern reviewers. Hiding AI assistance is disrespectful of the time of the people who review the contribution. It also leaves them unable to judge easily how much scrutiny the contribution needs.

## Building versus talking

The policy separates making a contribution from taking part in a conversation. AI help with a contribution is welcome when disclosed. The policy's prohibitions concern conversation: the project holds that everyone benefits from engaging with and learning from humans where it matters most, and it does not want AI used in direct human-to-human communication.

## Where the policy applies

Every repository in the `modelcontextprotocol` GitHub organization (github.com/modelcontextprotocol) is covered. That includes the specification, the SDKs, the reference servers and the tooling. A bug fix to an SDK and a proposed change to the specification therefore fall under the same disclosure rule.